Folder on disk or cloud bucket? The maker of a crossword-construction app runs a self-hosted Claude Managed Agents server on a single host, expects to reorganize storage within a year, and wants to know which choice makes that move easier for the uploaded grids and word lists.

Both are valid stores for the Files API, which is in preview on self-hosted servers. A directory is an option only for servers on one host. Files stay in their first store, and the two kinds differ after a change:

- **Earlier bucket:** The server can still read it, as long as it has access to it.
- **Earlier directory:** Its files return a `500` error until the store is changed back.

Either way, the earlier store must be kept. If the app runs on Docker Compose and picks a bucket, that bucket needs its own credential instead of the host's cloud role.